Discount stacking on the Claude API means that the Batch API discount and the prompt caching discount can be combined. The Batch API is meant for tasks that aren't time-sensitive, and prompt caching lowers the cost of repeated context. A developer doesn't have to pick between them. One exception is Claude Managed Agents: its sessions are stateful and interactive with no batch mode, so the Batch API discount doesn't apply there, although prompt caching multipliers do.